**Q: Can one Claude Code subagent both vet its shell commands and lint after it edits files, or is it one hook per agent?**

A subagent's frontmatter can combine several hooks. `PreToolUse` fires before the subagent uses a tool and `PostToolUse` fires after, and both match on tool name:

```yaml
---
name: code-reviewer
description: Review code changes with automatic linting
hooks:
  PreToolUse:
    - matcher: "Bash"
      hooks:
        - type: command
          command: "./scripts/validate-command.sh"
  PostToolUse:
    - matcher: "Edit|Write"
      hooks:
        - type: command
          command: "./scripts/run-linter.sh"
---
```

Here `validate-command.sh` validates Bash commands and `run-linter.sh` lints after file edits. On macOS and Linux, make both scripts executable. For a project-level subagent, accept the workspace trust dialog for the folder containing the agent file, or Claude Code skips these hooks.